A hackathon team at an event-lighting rental firm wanted to flag Claude security sign-offs made without any explanation. Their idea was to scan the data for sign-offs lacking a written note.

The Compliance API cannot support that scan. On Security posture, the claude.ai page that compares settings with Anthropic's recommended controls, a sign-off is an attestation. The page can ask a question when someone attests, and it sometimes requires an answer. The answer is stored with the attestation as its comment, with a limit of 2,000 characters.

Comments never leave through the API. The current-results endpoint returns none, and an Activity Feed activity neither includes the comment nor shows whether one exists. An attestation with a long explanation and one with no explanation cannot be told apart on that point, so the team can report who attested and when, but not whether a note was written.